Two tools, `get_files_manifest` and `get_file_transcript`, are made available to Claude by a marketplace plugin built to connect Claude to a user's complete longitudinal health history. No other tools appear on that plugin's Claude marketplace listing. Both belong to Health Data Avatar (HDA), whose tagline is "Your complete health history structured for Claude."